A small team runs an MCP server for a warehouse inventory tool. It listens on a custom port inside the office network. They want customers' agents in Claude Managed Agents to connect under their own identities, and they ask what must change first.

The mechanism is workload authorization grants (beta, available by request): Anthropic sends a short-lived JWT identifying the agent to the team's OAuth server, which returns an access token. The MCP server itself has three prerequisites:

- It implements MCP authorization, the authorization part of the Model Context Protocol specification.
- Its transport is streamable HTTP.
- It is reachable at a public `https` URL on the default port.

The inventory server fails the last one twice, being private and on a custom port. It needs a public address such as `https://mcp.example.com/mcp`.